**Synchronous and batch Scribe in the Zoom AI Services API, compared**

The AI Services reference in the Zoom plugin, a partner-built Claude plugin in Anthropic's knowledge-work-plugins repository, says that Zoom's current AI Services OpenAPI surface is Scribe-focused. It counts 6 operations on 4 path templates, all tagged Scribe. Those operations divide unevenly: one is synchronous and five deal with batch jobs.

| | Synchronous | Batch |
|---|---|---|
| Operations | 1 | 5 |
| Path templates | 1 | 3 |
| Path | `/aiservices/scribe/transcribe` | `/aiservices/scribe/jobs` and paths below it |
| POST operation ID | `createFastAsr` | `submitBatchAsr` |
| POST summary | Scribe (Synchronous) | Submit Batch Scribe Job |
| Methods used | POST | GET, POST, DELETE |

Each side has exactly one POST. A call to `POST /aiservices/scribe/transcribe` invokes synchronous Scribe, while a call to `POST /aiservices/scribe/jobs` submits a batch Scribe job. The operation IDs both end in `Asr`, and they are told apart by their beginnings: `createFast` for the synchronous endpoint and `submitBatch` for the batch submission.

Only the batch side has operations for looking things up afterward. One of them is `GET /aiservices/scribe/jobs`, with operation ID `listBatchJobs`, which lists batch jobs on the same path that accepts submissions. The inventory shows no GET or DELETE operation on `/aiservices/scribe/transcribe`.